**What was read, what was not, and what needs a ruling in claude-for-manufacturing**

An estimator reviewing a claude-for-manufacturing geometry estimate at Gate 3 finds inferred datums, operation-list assumptions and other matters needing a ruling collected in `questions_for_estimator`. Gaps in the reading go to `unreadables`, each stating the item, its location and why it matters; leaving it empty declares that everything was read. Both lists are required even though either may be empty. The third required list records each tolerance that was read, by `characteristic`, `value`, `reading_basis`, `source_ref` and `key_characteristic`, which is the KC label on the drawing or null. Its name is `tolerances`.